Saturday's playlist at a community radio station stopped at the 2 p.m. slot. The scheduling agent had asked permission to run a tool just as the studio router rebooted, and the reconnected Java client now filters that request out as old news.

A client rejoining a Claude Managed Agents session has to answer paused tool calls from the event history as well as from the live stream. A past call whose permission is `ask`, with no confirmation and no result, is still waiting. It gets the same confirmation event as in normal streaming, where `toolUseId` is the paused call's id:

```java
client.beta().sessions().events().send(session.id(), EventSendParams.builder()
    .addEvent(BetaManagedAgentsUserToolConfirmationEventParams.builder()
        .toolUseId(toolUseId)
        .result(BetaManagedAgentsUserToolConfirmationEventParams.Result.ALLOW)
        .build())
    .build());
```

`Result.DENY` refuses the call. The decision comes from a person or from your own rule, and it should be a denial when nobody is attending.